**Analytics API key integrations leaving the legacy endpoints**

An Analytics API key integration that called `/v1/organizations/usage_report/messages` or `/v1/organizations/cost_report` has to move, since those legacy endpoints are not available to Claude Enterprise organizations. On the beta Usage and Cost Analytics API, such an integration receives `null` for both `workspace_id` and `api_key_id`. Usage totals can also be higher. The legacy usage endpoint leaves out some Claude products, such as Cowork, text chats in Claude, and Claude Code in the terminal, and the newer API counts them.